**Lab exercise: predict the result of three Claude Tag Bundle calls (Python SDK)**

A Claude Tag Bundle loads a list of plugins into Claude's sessions in Slack. The beta Claude Tag API, available to Claude Enterprise organizations only, exposes that list in the Python SDK under `client.beta.organization.claude_tag.bundles.plugins`. Predict each outcome before reading the answer.

**Call 1: `retrieve` with a Bundle ID**

```python
import anthropic

client = anthropic.Anthropic()

result = client.beta.organization.claude_tag.bundles.plugins.retrieve(
    "capp_011CZkZjLP1cWxj5EtMmdgbq"
)
for plugin_id in result.plugin_ids:
    print(plugin_id)
```

In this exercise the Bundle holds one plugin, so the loop prints `plugin_01Hq3vX8kZcN2mB7pR4tY9wL`. The response has the type `bundle_plugins` and carries `bundle_id` and `plugin_ids`. An ID in the list doesn't prove that the plugin loads, since deleted plugins can appear too.

**Call 2: `update` with both IDs**

```python
result = client.beta.organization.claude_tag.bundles.plugins.update(
    "capp_011CZkZjLP1cWxj5EtMmdgbq",
    plugin_ids=["plugin_01Hq3vX8kZcN2mB7pR4tY9wL", "plugin_01Mr2wP7sU3aJ8vX5cY6nS9t"],
)
```

The Bundle now holds two plugins. The response is again a `bundle_plugins` object, and `plugin_ids` shows the new list.

**Call 3: instead of call 2, `update` with only `plugin_01Mr2wP7sU3aJ8vX5cY6nS9t`**

The original plugin is removed. An update replaces the entire list, so adding a plugin means naming the existing IDs along with the new one.

**Bonus question: a colleague adds a plugin in claude.ai between calls 1 and 2. What happens to it?**

Call 2 removes it, because the request leaves it out. For this reason, each update should be built from a fresh read. Entries that don't load can go back in the request, and an empty list removes every plugin from the Bundle.